Noting the home workspace of a Claude Managed Agents session needs nothing beyond the response that created it. That response includes the workspace's ID as a header, and code that already pulls this header from Messages API calls can use the same accessors, since they work across other Claude API endpoints too. The header to read is `anthropic-workspace-id`.